Dmitri, a freelance consultant setting up Claude Gateway for a client, cloned the anthropics/claude-code repository and noticed that the gateway's config file is not there. Only a template is.

That is by design in the Claude Gateway Terraform (Cloud Run) example. `gateway.yaml` is gitignored, and the committed template is `gateway.yaml.example`. Before applying, the user creates the real file from the template, working from the `terraform/` directory:

```bash
cp ../gateway.yaml.example ../gateway.yaml
```

He then replaces every `REPLACE_ME` in the new file. This step cannot be left half done, because Terraform reads `../gateway.yaml` and enforces through a precondition that no `REPLACE_ME` remains. One field follows its own rule: `public_url` stays at its placeholder for the first apply and is filled in afterwards, followed by a re-apply.